The developer behind a ski resort's snow-report agent wants it to keep a running log of trail conditions. She is setting up a deployment aimed at an environment whose tools run on the resort's own machines, and she finds nowhere in the Console to attach that persistent log.

Nothing is broken. In Claude Managed Agents (beta), the Console deployment form offers no memory stores when the target is a self-hosted environment. Such a deployment can still have one: she attaches the `memory_store` resource through the API or an SDK.

The resource rule for these deployments matches the rule for sessions. `memory_store` is the single accepted type, while `file` and `github_repository` are rejected. On the resort's side, the Python, TypeScript or Go `EnvironmentWorker` has to serve the sessions, because the `ant` CLI worker does not mount memory stores.